**Valid values for `autoModeClassifierModel`**

`autoModeClassifierModel` selects the model that Claude Code's built-in Auto mode safety check uses in Claude Desktop on 3P. Its value must be your provider's ID for an Anthropic model that the provider serves. Claude Desktop ignores a value that it can tell is something else, such as the Claude API's ID on Amazon Bedrock. A different failure occurs if the provider refuses the ID: every action that the built-in safety check reviews is blocked.